**Q: I'm new to this field and heard that computationally designed miniproteins are usually very stable. Is that true?**

It is, as a typical pattern. The thresholds reference of Anthropic's binder-gauntlet skill describes typical de novo miniprotein stability as a melting temperature (Tm) above 70 °C, with many above 90 °C, resistance to trypsin, and weeks at room temperature. It cites Chevalier et al. (Nature 2017) and Cao et al. (Science 2020), along with two large datasets: Rocklin et al. (Science 2017), which tested more than 15,000 designs for protease stability by display, and Tsuboyama et al. (Nature 2023), with 776,298 stability measurements on domains of 40–72 amino acids.